**When guarding a variable won't get an `rm` past Claude Code**

Adding `"${D:?}"` to `D=$(pwd); rm -rf "$D"` leaves the command flagged in Claude Code. The guard protects against an empty variable, whereas `D` holds a value, and that value can name your working directory or, with `$(git rev-parse --show-toplevel)`, your repository root. Such a target counts as a critical path, one that Claude Code shields from `rm` and `rmdir`. The remedy for a variable filled by a directory-printing substitution is to write out a literal path. The same remedy applies when a glob or trailing slash follows a normally set variable like `$HOME`.